The circuit breaker in Inference hooks for Claude Enterprise trips on sustained failures attributable to the organization's AI security server. Once it has tripped, Anthropic stops contacting the server and applies the organization's failure handling setting to every request, which either blocks the request or allows it without inspection. The breaker can reset automatically when the server returns verdicts again.